Four tools cover everything a 3D-printing shop's assistant does: quote a job, check stock, queue a print and read printer status. The printer link takes a while to come up, so the developer rebuilds the tool list each turn from whatever is online, and Claude Opus 5.5 loses earlier reasoning when the list shifts.

Preserved thinking on the Claude API records the set of `tools` in each `thinking` block's `signature` and requires a match when the transcript is replayed. For a small fixed set like this one, build the full `tools` array before the first request. Mark the two printer tools, which may not be ready, with `defer_loading: true`, and leave at least one tool non-deferred, because deferring all of them can get a 400. Store the array exactly as sent and replay it on every request without editing any entry.